The initial charter of the MCP Core Primitives Working Group, a Model Context Protocol community group, was dated 2026-11-11. It listed three active work items. Tool result shape had the status "Problem statement approved", tool result stability had "Problem statement seeking feedback", and the status of tool result audience was to be confirmed. None of the three had a target date set.